`disableAutoUpdates` is the setting that turns off automatic updates in Claude Desktop on third-party (3P). Set it to `true` when you deploy the offline installer, because the app cannot reach the update feed from an air-gapped network. Updates then become the administrator's job: you update the fleet by distributing each new offline installer through your MDM (mobile device management) system.